**Q: If I use Skills with Claude, do they all get loaded up front and eat my tokens?**

No. The Claude Skills Cookbook in Anthropic's anthropics/claude-cookbooks repository describes Skills as using a "Progressive Disclosure Architecture." Under that design, skills load only when they are needed, and the cookbook says this optimizes token usage. A Skill here means an organized package of instructions, executable code and resources that gives Claude a specialized capability, such as building an Excel file, and Claude discovers and loads these packages dynamically. The cookbook lists progressive disclosure first among its key features, and its second notebook, "Financial Applications," separately covers token optimization strategies.